**What shape does a web search API settings change have?**

*I'm writing typed models for organization settings updates from the compliance feed. What is inside the value for the web search API setting, and are its domain filters search-only?*

In Anthropic's Compliance API (`GET /v1/compliance/activities`), this entry in a `ClaudeOrganizationSettingsUpdated` activity's `updates` array has type `web_search_api_settings`. Its `current_value` and `previous_value` are optional objects or null. A `current_value` object has a boolean `is_enabled` and a `domain_filters` field that is an object or null. Inside `domain_filters`, `allowed_domains` and `blocked_domains` are each an optional array of strings or null.

```json
{
  "type": "web_search_api_settings",
  "current_value": {
    "is_enabled": true,
    "domain_filters": { "blocked_domains": ["example.com"] }
  }
}
```

The filters are not search-only. The allowed and blocked domain filters are shared by the web_search and web_fetch tools.